**Tracing a cited claim to the exact passage you sent**

Locating the evidence for a cited sentence is a two-step lookup, much like finding a book and then a page range. First identify which of your `search_result` blocks (retrieved content sent to the Claude Messages API) was used. Then find the run of text blocks within its `content` array. A citation of type `search_result_location` supplies an integer for each part: `search_result_index` answers the first step, while the pair `start_block_index` and `end_block_index` answers the second. The block pair only makes sense relative to the result selected in step one.